Meeting minutes for a homeowners' association sit in a long text file, and a volunteer developer wants Claude to condense them. His current routine is to open the file, copy everything, paste it into a request, and then repair whatever the paste broke.

With `ant`, the command-line tool for the Claude API, the copying step is unnecessary. Where a request has a string field, he can refer to a file by writing `@` followed by its path. For a file named `minutes.txt`, the reference is `@minutes.txt`. The CLI reads that file and inlines its contents into the string field when it builds the request. This `@path` reference is one of the CLI's advantages over `curl`, along with building bodies from typed flags or YAML on stdin instead of hand-written JSON. Next month he saves the new minutes to the file and runs the same command.